**Q: Our finance team tracks Claude by tokens used. Does Anthropic recommend a better number to watch?**

Anthropic recommends cost-per-outcome. On August 4, 2026, it published "A guide to cost visibility and control in Claude," which explains how IT admins can use the available controls to see and manage what Claude costs, along with best practices for deciding where to spend. The guide says it is helpful to treat AI's cost-per-outcome, instead of token consumption, as the primary metric of value. In practice, that means asking what a finished piece of work cost rather than how many tokens were consumed along the way. The guide addresses a range of businesses, from those rolling Claude out to thousands of employees to startups and single teams building applications on the Claude Platform.